`examples/` in the GitHub repository `anthropics/terraform-provider-anthropic` contains working configurations for the Anthropic Terraform provider (beta). The same repository documents each resource's arguments under `docs/resources/`. Those arguments are also listed on the resource's own page on the Terraform Registry, at `https://registry.terraform.io/providers/anthropics/anthropic/latest/docs`. Either location is the place to take argument names from when writing a resource.